**Q: Our config generator copies URL prefixes like `example.org/reports` into domain lists. It's about to feed a Claude Managed Agents toolset. Problem?**

For `web_fetch`, yes. On a Managed Agents agent toolset, a domain listed on the `web_fetch` entry cannot include a path, and `/reports` is a path. The rule covers both lists: `allowed_domains`, the only hosts that the tool can reach, and `blocked_domains`, the hosts that it can never reach.

Have the generator emit the domain alone, `example.org`, and check that the result still expresses what you want, since the entry no longer singles out `/reports`. This no-path rule is one of the differences between Managed Agents (Beta, header `managed-agents-2026-04-01`) and the Messages API, so a generator written for Messages API requests may need this change.